**Surely the most expensive Claude models know about the most recent events? And do they all think by default?**

Price and recency don't line up that way. The reliable knowledge cutoff is the date through which a model's knowledge is most extensive and reliable. It is October 2026 for Claude Opus 5.6 and Claude Sonnet 5.6, but June 2026 for the pricier Claude Fable 5.1 and Claude Fable 5.2, and June 2026 for Claude Haiku 5.5 as well.

All five use adaptive thinking, in which the model decides how much to think, steered by `effort`. Claude Fable 5.1, Fable 5.2, Opus 5.6 and Sonnet 5.6 are specified as "Adaptive (always on)". Claude Haiku 5.5 is specified as "Adaptive", with no always-on label.